**Q: Quiz for the experts. Claude Managed Agents, async tools: a script makes two tool calls, its code completes, and only one call has a result. Is the script open?**

A: Yes, unless the server has ended it. With async tools (beta), the agent calls tools through short scripts, and "open" is defined for both calls and scripts:

- A call is open until it has a result.
- A script is open until the server ends it, or until its code has completed and none of its calls is open.

In your example the first call is no longer open, but the second has no result yet, so it is. Completed code meets only half of the second condition for scripts. The script stays open until that remaining call gets its result or the server ends the script.